To cut costs, the finance lead of a restaurant group proposes trimming a staff benefit and assumes that editing the handbook page finishes the job. The handbook-updates skill in Anthropic's employment-legal plugin treats this as a risk. Its promise check asks whether a change is reducing something the old version promised. According to the skill, some states treat handbook policies as contractual, so reducing a benefit may need more than just updating the document. It names advance notice and consideration as things that may be needed, and adds that in some cases the reduction can't be done retroactively. Running the proposal through the skill produces a flag and a jurisdictional risk note, and adds a checklist item on whether notice or consideration has been addressed. A lawyer reviews that draft and decides.